An insurance agency's automation, which fills claim forms in a desktop program by looking at screenshots and clicking, was written a while ago. Its new maintainer finds an unfamiliar tool type in the requests and wonders whether it still exists.

Claude's computer use tool, which gives Claude screenshot, mouse and keyboard control of a desktop, has two earlier versions besides the `computer_toolset_20260801` toolset. Both are available in beta, and each is paired with its own beta header:

| Tool version | Beta header |
| --- | --- |
| `computer_20251124` | `computer-use-2025-11-24` |
| `computer_20250124` | `computer-use-2025-01-24` |

The header is required on every request, not just the first one of a session. A request that declares `computer_20251124` therefore carries:

```
anthropic-beta: computer-use-2025-11-24
```

The maintainer should match the header to the `type` in the `tools` entry and confirm that the model in use supports that version.